Players of a text adventure game say the narrator sometimes feels slow. The game calls Claude in Microsoft Foundry, and its developer has been tracking timings, failures and spending by hand in a spreadsheet.

Azure's standard tools cover Claude usage in Foundry, and each one answers a different question:

- **Azure Monitor** tracks API usage, latency and error rates. It shows whether the narrator's responses are slowing down or failing.
- **Azure Log Analytics** queries and analyzes request/response logs, which suits digging into the particular calls behind a complaint.
- **Cost Management** monitors and forecasts costs associated with Claude usage, replacing the spending column.

For the slowness reports, the developer starts with latency in Azure Monitor and then turns to Log Analytics to examine the logs for the affected period. Azure's logging services are configured within the developer's own Azure subscription.